**The account needed for the Claude API**

A developer who wants to work with the Claude API needs to know which of Anthropic's two account types applies. Accounts on the free, Pro, Max, Team, and Enterprise plans are Claude accounts. API access belongs to the other type, the Claude Console account. A Pro subscriber who starts building on the API, for example, would do that through a Console account, and can reuse the email address from the Pro plan for it.